**Q: Would adding CMEK to our HIPAA-ready Enterprise plan let us write Security posture comments, since they'd be under our own key?**

No. A data-handling setting that prevents saving comments still applies when you also use customer-managed encryption keys (CMEK), and the same is true if you use zero data retention (ZDR) for Claude Code. On a HIPAA-ready Enterprise plan, Anthropic stores the fields of each Security posture attestation, such as the control, value, and attesting account, but the comment usually cannot be saved. The comment is the written answer that accompanies an attestation. "Usually" leaves room for exceptions, and any comment that was saved is stored.